**Why does the dream request ask for a store when the transcripts have all the content?**

*I assumed sessions go in and memory comes out.*

That picture is missing one input. A dream in Claude Managed Agents, currently in research preview, works on a memory store that already exists: Claude verifies it, deduplicates it and reorganizes it, while the session transcripts supply patterns and insights to fold in.

The store doesn't need any content, though. When transcripts are all you have, create an empty memory store first, then pass its ID as the `memory_store` input. In Python, the entry in `inputs` is:

```python
{"type": "memory_store", "memory_store_id": store_id}
```

The dream then delivers its result as another memory store, separate from the empty one you supplied.